Three nested `if` blocks and a temporary variable clutter the response handler of a comic-book scripting tool. They exist only to find out whether Claude turned down a panel request and to avoid a null reference when reading the reason.

With the Anthropic C# SDK, one condition does both jobs:

```csharp
if (response.StopReason == "refusal" && response.StopDetails is { } details)
{
    Console.WriteLine($"Category: {details.Category?.Raw()}");
    Console.WriteLine($"Explanation: {details.Explanation}");
}
```

The left half tests whether the Claude API ended the response with the `"refusal"` stop reason. The right half, `is { } details`, succeeds only when `StopDetails` is non-null and binds it to `details`. `StopDetails` is the structured object that accompanies a refusal. Inside the block, `details.Category?.Raw()` yields the category value, with `?.` covering a missing category, and `details.Explanation` yields the explanation that the tool can show to the writer.